**Can't find `cma-server-keys` in my cluster**

*The upgrade instructions for self-hosted Claude Managed Agents mention this Secret. I don't have it, and there's no `cma-onprem-keys` either. We started on 0.15.0 and set `earlierNames: true`.*

Look for `cma-onprem-server`. On a Kubernetes deployment first installed at 0.15.0 or earlier, `earlierNames: true` in the server values file preserves the original object names, and this Secret's original name has a different ending. It holds the server API key and the encryption key.

All three Secrets map as follows:

| Holds | Your name | Documented name |
| --- | --- | --- |
| Server API key and encryption key | `cma-onprem-server` | `cma-server-keys` |
| Database password | `cma-onprem-db` | `cma-server-db` |
| Inference provider's credential | `cma-onprem-upstream` | `cma-server-upstream` |

Use your name whenever a documented command refers to one of these Secrets.